Imagine an agent whose memory records a user's preferred code style twice and also holds an older preference that later sessions overturned. The desired result is a fresh store in which the repeats are merged, the overturned entry carries the latest value, and new insights are surfaced. Claude Managed Agents produces such a reorganized memory store by reading the existing store alongside past session transcripts. The job that does this is a dream, a research preview feature on the Claude API.